# Briefing: How the dcf-model Skill Reaches a Share Price

**Subject.** The valuation steps of the dcf-model skill, which directs Claude in building discounted cash flow (DCF) models and is published in Anthropic's financial-services repository.

**Cash flows being valued.** Unlevered free cash flow (FCF) is NOPAT (net operating profit after tax) plus depreciation and amortization, minus capital expenditure, minus the change in net working capital. The first two adjustments are projected as percentages of revenue. The working capital change is a percentage of the change in revenue.

**Discounting.** The template covers five years, 2024E through 2028E, and assigns them these periods:

```csv
DCF Valuation,2024E,2025E,2026E,2027E,2028E,Terminal
Period,0.5,1.5,2.5,3.5,4.5,
```

Every year has a discount factor and a present value (PV) of FCF. After those rows come terminal FCF, terminal value and the PV of terminal value.

**Bridge to equity.** The sum of PV FCFs and the PV of terminal value together make enterprise value. Subtracting net debt yields equity value. The remaining lines report shares outstanding, implied price per share, current stock price and implied upside/(downside).

**Presentation.** Number formats follow the xlsx skill's standards. Amounts in millions use `$#,##0`, per-share figures such as the implied price use `$#,##0.00`, percentages use `0.0%`, and large numbers use `#,##0`. Years are text strings ("2024", not "2,024"), and headers always specify units, for instance "Revenue ($mm)". Thick 1.5pt borders enclose the 5-Year Cash Flow Projection, Terminal Value and Valuation Summary areas, along with Key Inputs, Projection Assumptions and each Sensitivity Analysis table.

**Caveat.** The repository states that its agents draft analyst work product for review by a qualified professional and do not make investment recommendations.